Before each deployment, a news summarizer runs a small Rust check that compares the model ID in its config file with the models that the Claude API lists. The developer reads a single response and worries that the list continues past it.

That worry is justified: list methods in the Anthropic Rust SDK (in beta) return one page at a time. Calling `auto_pager()` on the list call lets the check read every item, and the SDK requests further pages as the loop needs them.

```rust
let mut models = client.models().list(ModelListParams::new()).auto_pager();
while let Some(model) = models.try_next().await? {
    println!("{}", model.id);
}
```

Each `try_next()` yields one model. The loop ends when there are no items left, so the check needs no page-handling code of its own.